**Q: One seeded marketplace, several normal ones. Does a bulk update in Claude Code fail because of the seeded one?**

It doesn't. A bulk `marketplace update` passes over any seed-managed marketplace and goes on to update the rest of your plugin marketplaces, the catalogs that Claude Code installs plugins from. Seed-managed means an operator pre-populated the marketplace through `CLAUDE_CODE_PLUGIN_SEED_DIR`, and Claude Code regards it as read-only.

Two things follow. After the bulk run, the seed-managed marketplace has the same content it had before, because it was skipped. And targeting it by name behaves differently: `claude plugin marketplace update <name>` fails outright with `Marketplace '<name>' is seed-managed (<dir>)` and a hint to ask your admin.